A newly hired quality manager at a small fabricator finds four old defect reports on the same part, but the shop never kept records of the fixes. He does not know how a new report should describe that history.

The claude-for-manufacturing plugin's nonconformance report (NCR) contract covers this case. When prior NCRs exist but there are no CAPA (corrective and preventive action) records to judge, `recurrence` is `no_searchable_history` and `prior_ncrs_found` is above zero:

```yaml
recurrence: no_searchable_history
prior_ncrs_found: 4
```

The pairing works because `recurrence` judges whether a fix held, while `prior_ncrs_found` says whether the problem happened before. The NCR also states both points in words, as in the contract's example: "4 prior NCRs on this part; no CAPA records, so whether a fix held cannot be judged."